A 413 `request_too_large` error from the Message Batches API points to the total size of the batch request. When the submission exceeds 256 MB, the API might reject it with this error, so total size is one of the first things to verify. For a very large dataset, consider dividing the requests among multiple batches, which are also easier to manage than a single huge one.